The `flags` binding in the `STACK.md` template of Anthropic's On-Call Kit (anthropics/oncall-kit) points to a team's feature-flag tool, and it is read-only like all other bindings. Flag changes serve as timeline events for triage. Ramp-downs are proposed as plans, and humans execute them. The row's Notes placeholder states it this way:

```
{{flag changes are timeline events for triage; ramp-downs are proposed as plans and executed by humans}}
```